**Limiting a smart report to a group**

*How do I get a Claude Enterprise smart report to cover only my engineers? Do I have to set up groups by hand?*

You can filter a smart report by groups that use role-based permissions, and there are two ways to get those groups. One is creating them manually in Organization settings > Groups. The other is syncing them from your identity provider (IdP), which is possible if your organization uses SCIM directory sync. Hand setup is therefore optional when SCIM sync is in place and your IdP already has a suitable engineering group. Without SCIM directory sync, create the group manually, then select it as the team when you build the report.